**How many custom spinner tips can Claude Code load?**

*Question:* We're collecting a big list of tips for Claude Code's spinner. Is there a cap? I'm also nervous that one malformed entry will invalidate my whole settings file.

*Answer:* The cap is 200 tips. Claude Code counts that across both sources in `spinnerTipsOverride`: the inline `tips` array and the JSON file named by `tipsFile` (a field that requires v2.1.247 or later). A malformed entry won't take down your configuration. Claude Code drops the invalid tip, issues a debug warning, and doesn't reject the settings file. If one of your tips never appears in the spinner, that debug warning tells you whether it was dropped as invalid.